**I saw `from mcp_types import ...` in some Python MCP client code. That looks like a separate dependency, so I need to `uv add` it, right?**

You don't. The `mcp_types` package holds the Model Context Protocol's types, and it is installed along with `mcp`. The Python client tutorial (docs version 2026-07-28, which requires Python MCP SDK 2.4.0 or higher) installs only `mcp`, `anthropic` and `python-dotenv`, then imports from both packages:

```python
from mcp import Client, MCPError, StdioServerParameters
from mcp_types import CallToolResult, EmbeddedResource, ImageContent, Implementation, TextContent, TextResourceContents
```

So `Client`, `MCPError` and `StdioServerParameters` come from `mcp`, while protocol types such as `CallToolResult`, `EmbeddedResource`, `ImageContent`, `Implementation`, `TextContent` and `TextResourceContents` come from `mcp_types`.